**I added a folder via `additionalDirectories` in my repo's settings, but Claude Code still refuses to read it with the outside-read block on. What gives?**

`permissions.blockReadsOutsideWorkingDirectories` (v2.1.257 or later) doesn't accept directories that come only from repository settings. It counts those added with `--add-dir`, `/add-dir`, or `additionalDirectories` in user or managed settings. Entries in `.claude/settings.json` never qualify on their own. Entries in `.claude/settings.local.json` qualify only when git reports that file as untracked; if git tracks it, or the folder isn't a git repository, Claude Code treats it as repository settings. Move the entry to your user file, `~/.claude/settings.json`:

```json
{
  "permissions": {
    "additionalDirectories": ["../docs/"]
  }
}
```